Before a quarterly review, Henrik wants the investment picture for a household with several accounts. He also doesn't want to quote a balance that rests on out-of-date figures.

From the portfolio platform (for example Orion Connect, Addepar or Envestnet/Tamarac), the pre-meeting skill of Anthropic's Claude for Financial Advisors plugin pulls both household and per-account data for the review period. That covers holdings, market values, performance vs. benchmark, allocation vs. target and drift, realized/unrealized gains, income and fees, cash balances and large flows.

His second concern is handled where the connector exposes reconciliation status. Envestnet/Tamarac, for example, can return `reconciliationStatus` and `lastReconciliationDate`. The skill tells Claude to pull and surface that status, and to flag stale or unreconciled data before quoting balances built on it.